**Is Claude on Amazon Bedrock FedRAMP High no matter which AWS region I pick?**

No, the level depends on the region. Claude via Amazon Bedrock in AWS GovCloud is FedRAMP High, while Bedrock in the AWS US East/West regions supports FedRAMP Moderate. According to Anthropic, three ways of using Claude are FedRAMP High: Claude for Government, which is Anthropic's own authorized product; Claude via Amazon Bedrock in AWS GovCloud; and Claude via Google Vertex with Assured Workloads. A team that needs the High level on AWS should therefore run Claude through Bedrock in GovCloud rather than in the US East or US West regions.